Priya is a backend developer wiring up an endpoint that will receive event notifications from Zoom. She wants to know how to confirm that incoming requests really come from Zoom, and how the endpoint's address gets validated. She browses the Zoom plugin, a partner-built Claude plugin for planning, building, and debugging Zoom integrations in the anthropics/knowledge-work-plugins GitHub repository, and opens `partner-built/zoom-plugin/skills/webhooks/references/signature-verification.md`.

That file holds no instructions of its own. Under the heading "Signature Verification" it says: "This content lives in `verification.md` (URL validation + request signature verification)." It then gives a single link:

```markdown
- See: [verification.md](verification.md)
```

Both topics Priya cares about, URL validation and request signature verification, are covered in `verification.md`. The link is relative, so she finds that file in the same `references` folder of the webhooks skill and reads it there.